**Q: Fifty tool calls into a run, my Claude agent's history is mostly search results from the early steps. Is there a targeted way to drop just those?**

Yes: tool result clearing. It is one of the strategies in context editing, a Claude API feature that manages conversation context as it grows, and it clears old tool results from the context in agentic workflows like yours.

Those results otherwise stay in the input and count toward the context window on each later turn. Trimming them is useful for more than space, since accuracy and recall degrade as token count grows, an effect known as context rot. If the wider problem is that whole conversations regularly approach the limit, server-side compaction (beta, Claude 4.6 and later models and Claude Mythos Preview) is the primary strategy.